**Decision guide: matching a task to a Didit capability**

Didit is a plugin in the Claude marketplace whose MCP (Model Context Protocol) server lets Claude work with Didit's identity and fraud tools. Its listing describes several kinds of operational work, and the choice among them depends on the task at hand.

**If the task is to run a verification,** the relevant unit is the verification session. The listing says users can create and manage these sessions.

**If the task is to define how verifications proceed,** the unit is the workflow. According to the listing, users can build verification workflows with conditional branching, in which the path depends on a condition, and with webhooks, which send notifications to another system. Two of the listed compliance tools have "workflow" in their names: `didit_compliance_generate_workflow` and `didit_compliance_check_workflow`.

**If the task concerns compliance more broadly,** three further tools share the same prefix: `didit_compliance_requirements`, `didit_compliance_profile_set` and `didit_compliance_interview_next`. With the two workflow tools, they make five compliance tools in all.

**If the task is to look into something that needs attention,** it falls under investigations, which the listing says can be run across cases, blocklists and review queues.

**If the task is to follow cost or results,** the listing names three things that users can track: billing, credit balance and live conversion rates.